Porting a travel-planning bot to the Claude API, a developer puts the bot's standing instructions first in the `messages` list with role `system`. She also plans to drop budget reminders in anywhere she likes.

An entry with role `system` inside `messages` is a mid-conversation system message, available only on models that support it, and its position is restricted. It cannot be `messages[0]`, so the standing instructions belong in the top-level `system` parameter. It must come after a user message, or after an `assistant` message that ends in server-tool use. An ordinary assistant reply does not qualify as a predecessor.

A valid ordering for the Anthropic Python SDK:

```python
messages = [
    {"role": "user", "content": "Plan three days in Lisbon."},
    {"role": "system", "content": "Budget mode: suggest low-cost options."},
]
```

The entry must also end the list, as it does here, or precede an `assistant` turn.